Two surprises meet a developer at a satellite-imagery startup who adds a "team" command to a Rust terminal app. The code for reading the company's Anthropic organization is not available in the build at first, and once it works, only one batch of colleagues shows up.

Both have direct fixes in the Rust SDK. The Admin API, which manages an organization on Claude Platform, has to be switched on with the `admin` feature:

```bash
cargo add anthropic --features admin
```

The member list then offers two endings. `.await` returns one page, and `.auto_pager()` auto-pages.

```rust
// one page
client.beta().organization().users().list(UserListParams::new().limit(10)).await

// all pages
client.beta().organization().users().list(UserListParams::new().limit(10)).auto_pager()
```

The team command needs everyone, so it uses `.auto_pager()`. The Admin API is in SDK releases from August 26, 2026 on.